**Q: Our team calls the build "1.5.0". Is that the value I use to fetch it or make it the served version?**

No. In the Claude Enterprise Plugins API, `"1.5.0"` is the `manifest_version`, a version string reported on the object. The identifier that requests need is `id`, which begins with `pluginver_`, as in `pluginver_01Jd5sK2nQ8wE4rT6yU1iO3p`. Use it for `{version}` in URL paths and for `served_version_id`.

The two kinds of mistake fail differently in a path. A `{version}` without the `pluginver_` prefix returns `400`; the only exception is the literal `latest`, on endpoints that allow it. A value that has the prefix but is not one of that plugin's versions returns `404`. To map 1.5.0 to its `id`, list the plugin's versions and match on `manifest_version`.